Two follow-up messages into a conversation, a plant-care app's assistant has a smaller context than its developer expected. The app runs on Claude Haiku 4.5 with thinking on and returns each thinking block, the reasoning Claude writes before it answers, with the next request.

This is the model's default. Claude Haiku 4.5 keeps only the thinking of the turn in progress, and so do Claude Sonnet 4.5, Claude Opus 4.1, Claude Opus 4 and Claude Sonnet 4 on platforms that still serve them. As soon as the gardener types "and how often in winter?", that user message, which isn't a tool result, removes all earlier thinking blocks from the context. Stripped blocks from earlier turns use no context window and aren't billed.

To change the default, the developer can use thinking block clearing. Models such as Claude Haiku 5.5 keep thinking from all earlier turns by default.